"Which browser will it actually open?" asked Devin, a freelance recruiter, before letting Claude Cowork look through job boards for him. He does all his own searching in Chrome and would like Claude to work there as well.

On desktop, Cowork's browser use, meaning Claude navigating websites as part of a task, has two options. By default, Claude uses a browser built into the Claude Desktop app. If Devin's preferred browser is Chrome, Claude uses his own Chrome browser instead, through Claude in Chrome. For Devin, the Claude in Chrome route fits his wish, while someone with no such preference simply gets the built-in browser. In both cases the Claude Desktop app has to be open on his computer while Claude drives the browser. Cowork in Claude Desktop is available on all paid plans: Pro, Max, Ultra, Team and Enterprise.